After installing a Model Context Protocol (MCP) SDK, a client developer expects an optional protocol feature to start working, yet nothing happens. The behavior matches SEP-2133, the Final MCP extensions proposal created 2025-01-21. An extension is an optional addition to the MCP specification, and SDKs MAY implement extensions, which means a given SDK might not include the one he wants. Where an SDK does implement an extension, it MUST be disabled by default and require explicit opt-in, so installing the SDK alone does not switch it on. His first step is to check the SDK's documentation, which SHOULD list the supported extensions, and his second is to opt in explicitly if the extension is there. SEP-2133 is a historical record, and the current specification carries the authoritative rules.